**If my chatbot can't start Sign in with Claude directly, can it send people to `https://app.example.com/connect?token=...` and let that web page start it?**

That's ruled out too. A chatbot can't start Sign in with Claude (beta) because the callback can't reach the device that started the sign-in. Moving the button to a web page doesn't fix things when the page learns who the chatbot's user is from something that a person can forward.

A token in the page's URL is one example of such a thing. A code from the chatbot is another. The same restriction covers pages that identify an app's user this way: don't start sign-ins on them.